**Why keep a note of retired CA fingerprints?**

Printed fingerprints can understate which certificate authorities (CAs) a Claude Enterprise MCP tunnel depends on. After a lost CA or a failed or incomplete replacement, a proxy, perhaps on an added host, may go on serving the old server certificate. Blank output, or a fingerprint that an Owner can't find under **Certificates**, from an install that has ever connected is the other trigger. Lacking a record then halts all revocation and sends you to your Anthropic account team. With one, the old fingerprint goes on the in-use list. For research preview tunnels, this holds from release 3.0.0.